**Daily-brief quickstart: when does it run?**

Weekdays at 07:32, in the America/New_York time zone. The daily-brief quickstart in anthropics/claude-quickstarts is a Claude Managed Agents scheduled deployment, and its timing is set by a cron schedule in the frontmatter of `agents/daily-brief/deployment.md`:

```yaml
schedule:
  type: cron
  expression: "32 7 * * 1-5" # weekdays at 07:32
  timezone: America/New_York
```

Three fields make up the block. `type: cron` says the schedule is a cron schedule, `expression` holds the pattern `"32 7 * * 1-5"`, and `timezone` sets the zone in which that time is read when the run fires.